Instructions for performing a task well can reach Claude from the same place as its tools. When someone connects an MCP server, that server is able to hand Claude these instructions, called skills, together with the tools it offers. The Claude feature that makes this delivery possible is named Skills over MCP, also described as skills from MCP servers.